**How do I keep a Claude Tag custom connector from being available everywhere? Only a couple of teams should have it.**

Claude Tag gives an admin three ways to narrow a custom connector's reach:

- **Some channels:** restrict the connector on its own page.
- **One workspace or channel:** open that place's page, click **Add** under **Claude's access**, select **Connector**, select **Custom connector** under **Connect new** on the **Connectors** tab, and click **Continue**.
- **The places a bundle applies:** open the bundle's page, click **Add** under **What's in it**, choose **Connector**, and select **Custom connector**. The connector then applies wherever that bundle does.

The contrast is with adding a new host from the **Claude's connectors** tab, which switches the connector on in every workspace and channel when you save.